# Checklist: setting what a Claude Tag channel can reach

Use this list when deciding what Claude Tag, the Claude app in Slack, can read or contact from a channel. A bundle is the set of credentials, domains, and other access bound to a scope such as a channel.

**Inside Slack**

- Claude finds messages in public channels by keyword search, as any Slack user can.
- Reading a channel's full history requires that Claude be added to that channel.
- Workspace search has no off switch. To narrow it to channels Claude is in, use **Channels Claude can search**, which only an Owner can change.
- In channels that include guests, search is unavailable, and no setting enables it.

**Outside Slack**

- The channel sandbox connects only to allowed hosts, and Claude Tag settings contain no open-internet switch.
- For a specific public API, add its hostname to a bundle as a domain. An Owner or a Claude Tag admin does this.
- For broad web access, an Owner pins an environment on the scope with its network access level set to **Full access**.
- A `*` domain entry, called allow-all egress, lets requests that pass through Agent Proxy go to any host, limited to the ports and methods it allows.

**Who changes the setup**

- Creating a bundle and binding it to a scope takes an Owner or a Claude Tag admin. A channel manager can create one only for a channel assigned to them.
- Any channel member can create a scheduled job. The job runs with the channel's credentials, so it can't reach anything the channel itself can't.